**Decision Guide: Choosing a Zoom Endpoint for Events, Logs and Summaries**

Start from the question being asked, then pick the endpoint. The paths and operation IDs (operation names) come from the Zoom Meetings API reference in the Zoom plugin for Claude, in `anthropics/knowledge-work-plugins`. The base URL is `https://api.zoom.us/v2`.

**Do you need past or upcoming events?** For the history meeting and webinar list, call `GET /report/history_meetings` (`Gethistorymeetingandwebinarlist`). For the upcoming events report, call `GET /report/upcoming_events` (`reportUpcomingEvents`).

**Do you already have a webinar ID?** `GET /report/webinars/{webinarId}` gives the webinar detail report (`reportWebinarDetails`). Append `/participants` for `reportWebinarParticipants`, `/polls` for `reportWebinarPolls`, `/qa` for `reportWebinarQA`, or `/survey` for `reportWebinarSurvey`. These five mirror the per-meeting reports.

**Do you want a summary?** Leave the `/report/` prefix and use the three-operation Summaries tag, which covers meetings and webinars alike. To list an account's summaries, use `GET /meetings/meeting_summaries` (`Listmeetingsummaries`). To read one, send `GET` to `/meetings/{meetingId}/meeting_summary` (`Getameetingsummary`). To delete one, send `DELETE` to that same path (`Deletemeetingorwebinarsummary`). The list path is plural and the single-item path is singular.

**Are you looking for activity or logs?** Four reports apply, and two of their paths are similar:

- Sign-ins and sign-outs: `GET /report/activities` (`reportSignInSignOutActivities`)
- Meeting activities: `GET /report/meeting_activities` (`reportMeetingactivitylogs`)
- Operation logs: `GET /report/operationlogs` (`reportOperationLogs`)
- Remote support: `GET /report/remote_support` (`Getremotesupportreport`)

Before implementing any of these, check the Zoom API Hub operation page for the exact scopes, because scope names are defined per operation.